An A/B test on an escape-room hint bot showed identical token counts in both arms. The control arm tags the last content block of the latest user turn for caching. The test arm keeps that tag and adds the request-level switch:

```json
"cache_control": {"type": "ephemeral"}
```

The tie is expected on the Claude API. That top-level field enables automatic prompt caching, which places a breakpoint on the last cacheable block. An explicit `cache_control` marker with the same TTL (cache lifetime, 5 minutes by default for both) already sits there, so automatic caching is a no-op.

A mismatch is less forgiving. If the developer sets `"ttl": "1h"` on the top-level field while the last block's marker stays at 5 minutes, or the reverse, the request fails with a 400. Removing the last-block marker lets the automatic breakpoint do the work, on models and platforms that support it.